**`client.beta.sessions.create`**

In the Anthropic Python SDK, `client.beta.sessions.create` makes a Claude Managed Agents session, which binds an agent to an environment (a reusable container spec) and to any mounted files. Supplying the agent's `id` and `version` reuses a versioned agent that was created earlier, and `resources` lists the files to mount.

```python
session = client.beta.sessions.create(
    environment_id=env.id,
    agent={"type": "agent", "id": agent.id, "version": agent.version},
    resources=[{"type": "file", "file_id": dataset.id, "mount_path": MOUNT_PATH}],
    title="Sales analysis",
)
```